`cfg.provider` selects the API surface in the computer-use-best-practices demo of Anthropic's anthropics/claude-quickstarts repository. The default, `"anthropic"`, is the first-party API. `"vertex"` means Google Cloud via `AnthropicVertex`, and `"bedrock"` means AWS via `AnthropicBedrock`. The file `.env.example` lists the credentials each one expects. Vertex and Bedrock also need optional SDK dependencies that `requirements.txt` does not include, so the matching one of these has to be installed:

```bash
pip install "anthropic[vertex]"
pip install "anthropic[bedrock]"
```